**The user profile outlives the connection**

A user profile (`uprof_…`) is the record in your organization that represents a Linked billing customer, and it stays in place after an unlink. The Claude Console marks it **Unlinked**. In that state you can still serve the customer by setting `bill_to: "self"`, which puts the cost on your organization. To link them again, send them to approve with the profile that already exists. Creating another one would divide their usage history between two profiles. Linked billing is part of Claude Platform OAuth, a beta service.